GrowthBook Skills, a Claude marketplace plugin, can safely archive or delete stale feature flags, according to its listing, and it does so with automated code-reference inlining. Both options, archiving and deletion, are part of the plugin's flag management skills. The command that the listing gives for safely removing stale flags is:

```
/growthbook:flag-cleanup
```